The lesson after "The 4D Framework" in Claude Academy's AI Fluency for Creative Work puts the inner loop, the pairing of Description and Discernment, to work on the learner's own practice. Learners describe three things: what they make, how they make it, and how they work. They then convert those descriptions into standards they can evaluate against.